**Decision guide: keep a Claude tier in the cost-search grid, or move it out?**

When you search model × effort cells for the cheapest Claude configuration that clears a quality floor, each candidate tier either sits in the grid or in the above-grid extension, a holding place that is probed only under a specific on-fail trigger. The cost-plausibility screen makes the assignment. Ask two questions about the tier.

*Could its low-effort cell cost less than the medium-effort cell of the next tier down?* Consider every projection inside the documented error band. If any of them comes in under that bar, keep the tier. One point estimate is not enough to prove that it can't, since measured projections have missed by about 2× on the optimistic side and 2.8× on the pessimistic side.

*Is there token-economy evidence that the tier closes the gap?* Smarter tiers use fewer tokens per task. The size of the saving varies with the workload's regime and with the pair of models compared, and the economies measured so far come from single draws, so they indicate a direction and no reliable magnitude. If measured or reported evidence suggests the tier closes the gap in your regime, keep it.

Move the tier to the extension only when both answers are no. An uncertain answer keeps the tier in, because the screen is deliberately one-sided. Including a tier by mistake costs little: the entry probe is its cheapest cell, and a failure there prunes an entire column. Excluding one by mistake produces no signal, and the on-fail extension trigger is the only mechanism able to catch it.